The macOS Lifecycle Workflow page in the video-sdk skill of the Zoom plugin, a partner-built Claude plugin, includes a flowchart of eight stages for a Zoom Video SDK app. In order, the stage labels are:

1. Fetch token
2. Initialize SDK
3. Attach delegates
4. Join session
5. Start camera/mic/share
6. Process participant and media events
7. Leave session
8. Cleanup windows and SDK resources

Each stage leads directly to the next one, with no branches.